**String parsing to extract JSON from a Claude reply**

String parsing pulls the JSON out of a Claude reply that has other text around it. The Claude Cookbook recipe "Prompting Claude for JSON mode" (March 3, 2024) shows it in Python as `extract_json`, which slices from `response.index("{")` through `response.rfind("}")` and hands the slice to `json.loads`. For long, complicated prompts with multiple JSON outputs, this brace search does not work, and XML tags are the suggested alternative.

```python
import json

def extract_json(response):
    json_start = response.index("{")
    json_end = response.rfind("}")
    return json.loads(response[json_start : json_end + 1])
```